**`download_dir`: permissions, mount options and access**

`download_dir` (TypeScript: `downloadDir`) is the file policy option naming the download directory for the browser toolset, in beta in the Anthropic Python and TypeScript SDKs. Prepare that directory yourself:

- Create it with mode `0700`.
- Mount it with `noexec,nosuid,nodev`.
- Make sure no other tool available to Claude, a shell or a file tool for instance, can get to it.